An application allowlist at Hana's company blocks anything started from a user's home directory. Her data engineers use SSH remote sessions in Claude Desktop, which run Claude Code on the Linux host, so Hana wants a copy of Claude Code that root can preinstall.

She downloads three files into an empty folder on a Linux machine that can reach `downloads.claude.ai`: the manifest, its signature and the program. `CODE` is the `Bundled Claude Code version` listed in the Claude Desktop release notes for the release the devices will run. `CODE_BUILD` is the build for the host.

```bash
CODE="<Claude Code version>"
CODE_BUILD=linux-x64   # linux-arm64 on aarch64; linux-x64-musl or linux-arm64-musl where ldd --version names musl
curl -fsSLO "https://downloads.claude.ai/claude-code-releases/$CODE/manifest.json"
curl -fsSLO "https://downloads.claude.ai/claude-code-releases/$CODE/manifest.json.sig"
curl -fsSL -o claude "https://downloads.claude.ai/claude-code-releases/$CODE/$CODE_BUILD/claude"
```

Preinstalling also needs Claude Desktop's remote server, and Hana verifies the signature and checksums before either program reaches a host.